A demanding artifact may need more revision rounds than the default of 3 that Claude Managed Agents (beta) allows an outcome (a task graded against a rubric). The allowance can be raised as far as 20. The optional integer that controls it is `max_iterations`, set on the `user.define_outcome` event, as in this Python dict:

```python
{
    "type": "user.define_outcome",
    "description": "Build a DCF model for Costco in .xlsx",
    "rubric": {"type": "text", "content": RUBRIC_MD},
    "max_iterations": 20,  # the maximum; 3 if omitted
}
```